`remoteControlAtStartup` works in only one direction when placed in Claude Code's project or local settings (`.claude/settings.json` or `.claude/settings.local.json`). The key controls whether terminal sessions auto-connect to Remote Control. Claude Code ignores `true` in these files, so committing one can't enable Remote Control for everybody who opens the repository. A `false` is honored:

```json
{
  "remoteControlAtStartup": false
}
```

That value disables auto-connect for the repository and takes effect even when managed settings set the key to `true`.